A hobbyist is wiring a plant-care assistant to a Model Context Protocol (MCP) server. It has to ask how much light a plant gets, and the user picks exactly one of three plain words. He wants the least elaborate way to describe that field.

MCP proposal SEP-1330, created on 2025-08-11, defined `UntitledSingleSelectEnumSchema` for this: a single-select list of values with no per-value titles. Its TypeScript shape is `{ type: "string"; title?: string; description?: string; enum: string[] }`. It relies on the plain JSON Schema keyword `enum` and is the simpler choice when values are human readable.

```json
{
  "type": "string",
  "title": "Light level",
  "enum": ["Shade", "Partial sun", "Full sun"]
}
```

The optional `title` here names the field, while the values display as written. Later protocol changes are absent from SEP-1330, so the current MCP specification is authoritative.